Building a full investment proposal for a prospect is the job of the firm's analyst team under Anthropic's Claude for Financial Advisors plugin. The analysts work from an internal document called the Analyst Handoff, and their proposal comes as a separate step after intake. Allocation proposals, fee schedules and expected-outcomes modeling belong to that proposal, so Claude is told not to produce them at intake. Performance projections, return assumptions and transition/ACAT paperwork are excluded too. These limits define the scope of the prospect-intake skill, which supplies the handoff.